**Q: Search Analytics API request is invalid, and I suspect my filters. Which skill in the Automations.app Search Console plugin?**

Use `gsc-api-filter-compatibility`. It is one of the 12 skills in GSC (Search Console) Optimizer - Automations.app, a Google Search Console plugin listed in the Claude marketplace, and its stated purpose is repairing invalid API requests. The skill validates Search Analytics filter operators, which addresses your suspicion directly. Its checks extend past operators, though: the listing also names dimension grouping, search appearance, branded classification and advanced search scope compatibility, so those parts of the request fall within its validation too.